**Q: Direct mode, dispatcher restarted, old pod gone. Sandbox deleted or kept?**

A: That depends on its history. After a restart on the direct path (`-claim-mode direct`), `cma-dispatcher` from anthropics/anthropic-cli holds none of the nonces that sandbox pods authenticate with. Once a Sandbox's pod is gone, there are two outcomes:

- With no recorded handoff and no stored workspace claim (the volume claim behind `/workspace`), the Sandbox is deleted, and the next handoff recreates it.
- Stored with a claim, or past the first collection of a work item, the Sandbox is kept and re-armed. The dispatcher suspends it if it isn't already suspended, writes a fresh nonce Secret and points the fetch container at it, so the resumed pod starts with the new nonce.

Any read that fails while resolving such a Sandbox fails the handoff.